**Where are the per-channel format rules for Common Room's compose-outreach skill?**

They are in the skill's reference file, `references/outreach-formats-guide.md`. That file holds detailed format rules, examples and tone guidelines for each outreach channel. The compose-outreach skill belongs to the partner-built Common Room plugin in Anthropic's knowledge-work-plugins GitHub repository, and it has Claude write three clearly labeled formats from the strongest hooks, meaning the signals that give a reason to make contact. Those formats are an email, a call script and a LinkedIn message, and the skill tells Claude to follow `references/outreach-formats-guide.md` when writing them.